`computer-use-2025-01-24` is the beta header required by `computer_20250124`, an earlier version of the computer use tool that lets Claude operate a desktop. Five models are listed for this version: Claude Sonnet 4.5, Claude Haiku 4.5, Claude Opus 4.1, Claude Sonnet 4, and Claude Opus 4. Four of them, all except Claude Haiku 4.5, are retired on Anthropic-operated platforms. Partner-operated platforms set their own retirement schedules, so the retired status on Anthropic-operated platforms doesn't determine a model's dates there.